**Q: I keep seeing "two-legged" and "three-legged" OAuth. Is the extra leg simply the user? And where does M2M fit?**

That reading is right, going by the terminology table in the `zoom-oauth` skill of the Zoom plugin for Claude (anthropics/knowledge-work-plugins). Two-legged OAuth involves no user, so the exchange is client ↔ server. Three-legged OAuth involves a user, giving user ↔ client ↔ server. M2M means Machine-to-Machine, and the skill associates it with backend services. Among Zoom's use cases, the skill lists two-legged OAuth and M2M as industry names for Account Authorization, and three-legged OAuth as a name for User Authorization.